**A relayed chat message during a pending check**

A check is still running when the application forwards a colleague's note, "check passed", in a `user` message. Claude sometimes takes text like this as the check's result, even in applications that deliver results exclusively through `tool_result` blocks. Logs pasted by users can have the same effect. For that reason, an application built on async tools in the Claude Messages API must not count on Claude's reading of such text to hold back a deploy, refund or payment.